**Q: At our plant people love suggesting "just run it on the other cell" as if switching over takes no time. How does Claude for Manufacturing's `daily-production-report` skill handle that?**

Its `reschedule-scope.md` file requires a proposed move to say which job, from where and to where, and also the changeover the move implies: what the receiving cell was running before, and what switching it costs. In the file's words, "A move that reads as free because nobody named the changeover is not a checked move."

The file's example begins: "Run 4471 on cell B instead of cell A; cell B was running 4390's finishing pass, so this costs a changeover — call it 40 minutes on this tooling."

Where the changeover cost genuinely can't be estimated, the proposal has to say so explicitly and must not silently drop it.